**Installing the Anthropic Ruby SDK for OpenTelemetry**

The `anthropic` gem is the Anthropic Ruby SDK, and OpenTelemetry setup calls for its latest version. If your `Gemfile` doesn't list it yet, add it:

```bash
bundle add anthropic
```

If the `Gemfile` already lists it, update it:

```bash
bundle update anthropic
```

An application that doesn't use the OpenTelemetry SDK yet also installs it with a console exporter for printing spans:

```bash
bundle add opentelemetry-sdk
```